Forty is the most weight any one criterion can hold out of a total of 100. Past that point a single requirement effectively decides the outcome, turning the rubric into a one-question screen with the remaining criteria as decoration. Both numbers apply to the should-have tier, the weighted and scored part of the rubric in hiring-screener, a skill that ships in Anthropic's Small Business plugin.